A real-estate site feeds Claude 9,000-pixel-wide panoramas, and they are refused. The developer tries adding `"transformations": { "oversized_image": "downsize" }` to the image block, hoping the server will shrink them first.

That will not help. In the Messages API, `oversized_image` decides whether an image beyond the model's resolution limits gets resized (`"downsize"`) or rejected (`"error"`). The Claude API's hard limits are separate rejections: 8,000 px on the longest side, plus a stricter per-image limit on requests carrying many images. Neither value lets a picture past them, so the panoramas must be scaled down before upload.

The setting also leaves other processing alone. Format conversion and orientation correction go ahead as usual, and so does padding, which adds empty pixels and never discards content.